Priya runs a two-person studio and has a booking app half finished. Before she shows it to her client, she wants to know where a newcomer would get confused, but she has no research team. TheySaid, a plugin listed in the Claude marketplace, is built for this kind of question. It runs AI-powered usability tests, meaning tests of how easily someone can use a product, on any live app, prototype or design, and returns actionable insights, all from the chat. Priya can add it from its marketplace page with the "Add to Claude" button, then set up a test on her app from the same conversation where she is already working.